A university's central IT group delivers Claude Code policy from a server, while a lab administrator installs a policy file on the lab's machines. He has been copying his entries into the central policy by email request, because most of his file seems to be ignored.

The managed setting `managedSourcesBehavior`, which requires Claude Code v2.1.242 or later, decides whether one managed source applies or all admin sources combine. It takes one of two strings. With `"first-wins"`, the default, the source that Claude Code selects supplies the policy, and lower sources contribute only the keys Claude Code reads from every admin source. With `"merge"`, every admin source delivered contributes its keys, combined by rules that depend on the kind of key.

Setting `"merge"` in the highest-priority source would let his file contribute. It should be set only when developers can't create or edit an MDM policy or managed settings file on their machines.